Minutes before a meeting, a growth marketer needs December's signup count. A colleague there always asks how a number was pulled, so she wants to be able to show that too.

She uses the `/analyze` skill in Anthropic's Data Analyst plugin:

```
/analyze How many new users signed up in December?
```

The skill treats this as a quick answer, its level for a single metric, simple filter or factual lookup. For quick answers it gives Claude two presentation instructions. The first is to state the answer directly with relevant context. The second is to include the query used, either collapsed or in a code block, for reproducibility. The marketer can read out the figure in the meeting and pass the query to her colleague, who can use it to reproduce the result.